A freelance developer has been hired by a trade association to automate its online seminars on Zoom. She has a list of API calls to make and needs to know which permission name goes with each one.

The Zoom plugin in Anthropic's knowledge-work-plugins GitHub repository, at `partner-built/zoom-plugin`, contains that lookup. Its file `skills/oauth/references/granular-scopes.md` is a reference to Zoom's granular OAuth scopes, the permission strings listed for individual API endpoints. The file names its origin as https://developers.zoom.us/docs/integrations/oauth-scopes-granular/.

She opens the file, goes to the Zoom Meeting heading and finds the Webinars table beneath it. One column gives the API endpoint and the other gives its granular scopes. For instance, "List webinars" sits beside `webinar:read:list_webinars` and `webinar:read:list_webinars:admin`, and a second row for that endpoint gives `webinar:read:list_webinars:master`.